An OIDC identity provider such as GitHub Actions becomes known to a Claude Platform organization through a registration that also says how Anthropic gets the provider's signing keys. That choice is a discriminated union whose `type` is `discovery`, `explicit_url` or `inline`, for example:

```json
{"type": "explicit_url", "url": "..."}
```

The object goes in the `jwks` field. The resource holding it is the Workload Identity Federation issuer, called a federation issuer and identified by an `fdis_` prefix.